**Commands that can end a running Claude Code watch**

Starting a `/loop` while Claude is watching a pull request ends the watch, the ongoing work that `/ship` or `/steward` began in Claude Code. The `Stopped watching` line then reads `another loop took its place`, or `its check-ins were replaced` in versions before v2.1.331. Typing `/ship` or `/steward` a second time also ends it, with `your new command took over this session`. Switching sessions is a third cause: `/branch`, `/resume`, and `/clear` can each move you elsewhere, which is reported as `you moved to another session`.